viaNexus vAST, the technology behind the viaNexus financial data server for AI agents, authenticates machines using OAuth 2.0 (PKCE) with signed software statements. Short-lived, scoped tokens take the place of static API keys. viaNexus calls the feature "Fintech-Grade Machine Auth" and says that it eliminates credential leaks in production AI workflows.